**Q: I use a tool runner on a message thread. After a reply stopped early I changed a value through `set_messages_params()`, but the resume still used the stopped call's old argument. Why?**

On a message thread (beta) in the Anthropic Python SDK with `resumption` enabled, the arguments of a call whose reply stopped early carry over to the resume. `set_messages_params()` doesn't replace those carried-over arguments in two cases: when you edit a value in place, and when you give it the thread's own value. Use `thread.update()` to replace them, including when a tool runner is driving the thread. Keep in mind that the API rejects a resume that changes most request fields, so not every replacement is accepted.